Mechanics in a repair shop talk to a diagnostic assistant that has a thick service manual cached at the top of each conversation. Torque-spec questions are trivial, and intermittent electrical faults are not. To get deeper analysis, the developer currently opens a second conversation with stronger settings and sends the manual again.

That workaround is unnecessary on Claude Opus 5.5 and Claude Fable 5.1. Both models can change effort, the setting for how many tokens go into a response, in the middle of a conversation. The developer sends a per-message `output_config` with the new level, and the prompt cache is preserved.

A session on Claude Opus 5.5 might sit at its `medium` default for lookups and rise to `xhigh` for the wiring fault. Claude Fable 5.1 defaults to `high` and could step down for routine turns once evals show quality holds.